For months, staff at a theater company have written their wishes for more Claude budget into a shared spreadsheet. A developer plans to import that backlog so that each line becomes an official ask. The Spend Limits API for Claude Enterprise cannot do that import, because spend limit increase requests are not created through it. A request comes into being when the member clicks **Request more usage** in claude.ai. The workable plan is to have each person on the spreadsheet click that button, then pick the requests up with `GET /v1/organizations/spend_limit_increase_requests`. A request has the status `pending` while it awaits admin action, and it finishes as `approved` or `denied`, both of which are terminal. Reading the list takes an Enterprise Admin API key with `read:spend_limits`; approving or denying takes `write:spend_limits`.